Claude Science, Anthropic's beta product for running scientific analyses, is not going away. It is moving out of the standalone Claude Science desktop app and into Claude itself. Access to the standalone app ends December 16, or January 8 for Enterprise. Anthropic says that existing projects won't be deleted, but they also won't move into Claude unless the user takes action.